**I remember Sonnet and Haiku having different rate limits from Opus on the Claude API. Still true? And did I need to apply for the increase?**

That changed on June 26, 2026, when Anthropic raised rate limits across the Claude API. Claude Sonnet and Claude Haiku limits were brought in line with Claude Opus at every usage tier. The tiers themselves were consolidated into three, named Start, Build, and Scale. There was nothing to apply for, since no action was required. Most organizations moved up to a higher tier, and no organization ended up with lower limits than before. Your tier and current limits can be viewed in the Claude Console at platform.claude.com/settings/limits.